**Q: I usually have a workbook and a slide deck open side by side. If I explain my project to Claude in Excel, does the PowerPoint side have any idea what we talked about?**

It does. In the article "Advancing Claude for Excel and PowerPoint," Anthropic announced that its two add-ins, Claude for Excel and Claude for PowerPoint, had begun sharing the full context of a user's conversation across all open files. Each action Claude takes in one application is informed by everything happening in the other. What you established while working on the spreadsheet therefore carries over when you turn to the slides, and the reverse holds as well. At the time of the announcement, this communication between the two add-ins was in beta.